An API key should not be typed directly into a workflow file when setting up Claude on GitHub. The recommended alternative is to store the key as a GitHub Secret and have the workflow read it through a `secrets` expression:

```yaml
anthropic_api_key: ${{ secrets.ANTHROPIC_API_KEY }}
```

This rule, worded "Use GitHub Secrets for API keys - never hardcode them", is the second best practice in the FAQ of Claude Code Action (anthropics/claude-code-action).